A higher price is no proof of a higher score, which is why the return on a costlier Claude model needs measuring on your own workload. On the 44 DeepResearch Bench II tasks scored for every model, at default effort on the Messages API, one model landed 1.9 points below Claude Opus 5.5 at 2.9 times its cost. It also showed no measurable gain over Claude Sonnet 5.5 at 4.3 times the cost. That model was Claude Fable 5.2.